**Worked example: a Medicaid screening run with the fraud-detection skill**

Suppose a payer's claims are already in `corpus.duckdb`, following the canonical 6-table schema in `claims-schema.sql`. The other two inputs that the fraud-detection skill in anthropics/healthcare requires are set to quarter `2026q3` (the NCCI/PFS rule set to cite against) and line of business `medicaid`.

First comes the run directory. Each invocation gets a minute-stamped directory, so earlier runs stay side by side.

```bash
export FRAUD_OUT_DIR="$CLAUDE_HEALTHCARE_DATA/fraud-detection/out/run-$(date +%Y%m%d-%H%M)"
mkdir -p "$FRAUD_OUT_DIR"
echo "$FRAUD_OUT_DIR"
```

The printed absolute path becomes `outDir` in a call to the Workflow tool. Its `scriptPath` is `${CLAUDE_PLUGIN_ROOT}/skills/fraud-detection/workflows/investigate.js`, and its `args` are:

```json
{ "corpusDb": "<abs path to corpus.duckdb>", "quarter": "2026q3", "lob": "medicaid", "pluginRoot": "${CLAUDE_PLUGIN_ROOT}/skills/fraud-detection", "dataRoot": "<abs $CLAUDE_HEALTHCARE_DATA/fraud-detection>", "outDir": "<abs FRAUD_OUT_DIR>" }
```

While it runs, the user can watch the fan-out live with `/workflows`.

The workflow's sandbox has no filesystem, so its result must be written to disk afterward. The skill tells Claude to save the returned JSON verbatim to `$FRAUD_OUT_DIR/workflow-result.json` with the Write tool; it can be 50KB+, so a Bash heredoc is not used. The next step is required. Every script honors `FRAUD_OUT_DIR`, but the variable does not survive between separate Bash calls, so it is exported again to the same absolute path:

```bash
export FRAUD_OUT_DIR="<abs path printed earlier>"
node "${CLAUDE_PLUGIN_ROOT}/skills/fraud-detection/scripts/apply-stages.js"
```

The directory now holds `referrals.adjudicated.json`, `referrals.final.json`, the canonical `referrals.json` (equal to final), and two sidecars for the renderers, `source-excerpts.json` and `providers.json`.